The error handler in a museum audio-guide project logs every failed setup call as "unknown", and two codes keep showing up when it links workspaces to the team's Amazon S3 bucket. Both come from Admin API requests that attach customer-owned storage, the Enterprise Frontier Safeguards (EFS, in beta) feature that keeps a workspace's Sealed Safety Data in the customer's own bucket.

`transcripts_storage_required` means that setting `inference_data_privacy.safeguards_storage` isn't enough. The same request must also set `inference_data_privacy.transcripts_storage`, the destination for Transcripts and Safety Cases, to type `external` with the same ID.

`storage_profile_mismatch` means that the bucket and the workspace must have the same user profile, or both have none. The error's `message` says what to do, so the handler should show that text in full.

Both codes arrive in `error.details.error_code`. Unless the `message` lists changes that were saved, the failed request changes nothing.